**Every recruiter on our team sends offers that look different. I built my own /offer-package skill in Claude Cowork. Would handing it to the others help?**

It would. A custom skill like `/offer-package`, saved from your own offer task in Claude Cowork, carries your offer template, your email tone, and your branded deck layout. Share it with your teammates and every recruiter and hiring manager can produce the same quality of offer artifact, whether that is the candidate email, the filled offer, or the screenshare deck. Candidates benefit too, because they get a consistent experience no matter which team is closing them.